**Working out what one employee can actually reach**

At a logistics company on Claude Enterprise, an IT lead named Kwame manages staff whose access depends on which groups they belong to. A warehouse planner reports that she can't use something her colleague can, and Kwame starts comparing group lists by hand to find the difference.

The Claude Enterprise plan has a member role for this arrangement and a way to inspect it. When setting a member's role, an admin can select "Custom." Access for a member with that role is controlled through group memberships and custom roles.

To see exactly what the planner can access, Kwame finds her row in the member list, opens the "⋮" menu on the right side of the row, and selects "View effective role." Doing the same for her colleague, if he also has the Custom role, gives him two results to compare.